A throttling routine that needs the token limit must look in a different place once its OpenAI SDK client targets the Claude API. Under Anthropic's OpenAI compatibility layer, that value comes in the `x-ratelimit-tokens` response header. Any lookup under OpenAI's own name finds nothing, because `x-ratelimit-limit-tokens` is not returned. Anthropic's standard limits for `/v1/messages` govern these requests.